**Anthropic Go SDK 2.2.0: message threads and reports by dimension**

Version 2.2.0 of the Anthropic Go SDK, released on 2026-10-23, added support for message threads. It also added usage and cost reports by dimension and marked the older reports as legacy. The usage and cost reports were extended again in version 2.8.0, released on 2026-11-09, which added parent organization filtering and grouping.